# Design note: a multi-day Claude Science analysis on a Slurm cluster

**Goal.** Run a several-day analysis on one Slurm cluster from a Claude Science chat.

**Connection.** We use remote control, with code in its sandbox. SSH from the Claude desktop app is the fallback if a firewall blocks remote control. SSH would mean shell commands run as the user with no sandbox, and the user's computer staying awake with the app open while Claude works.

**Interactive steps.** To keep data loaded between steps, we ask Claude to run the chat's code in one Slurm job. The job uses our allocation until it sits idle for half an hour or hits its time limit. The limit is 8 hours by default, so longer sessions require asking for a different one.

**Heavy steps.** For large jobs or GPUs, we ask Claude to submit a Slurm job. Multi-node runs and our own Slurm scripts require allowing Claude to submit the job as the user, outside the sandbox.

**Gaps.** A machine that goes offline or sleeps can reconnect by itself, even days later, until it is disconnected. It must be allowed again after a restart or after three days unused by the chat (one day on Claude Code 2.1.358 or earlier). With several of the user's chats connected, that can shrink to four hours.

**Results location.** To move results later, run this on the machine, with a new or empty folder outside the data folders:

```bash
~/.local/bin/claude update && ~/.local/bin/claude remote-control --only-plugins claude-science --config claude-science.work_folder=/path/to/folder
```

It works only with the sandbox on, and Ctrl+C comes first if the machine is connected in an open terminal.